The admin form at a drone delivery startup has one text box for "where Claude runs" in each Slack channel, and the developer needs to know what to allow and which failures to explain.

That box maps to `environment_id` in the Claude Tag API (beta, Claude Enterprise organizations only), shown as **Environment** in claude.ai. It decides where sessions run and accepts two kinds of ID: `env_` for an active environment, or `ccpool_` for a self-hosted runner pool. A restricted pool follows separate rules.

```json
{"settings": {"environment_id": "ccpool_..."}}
```

The form can translate two errors into plain messages. A `404` means that the organization doesn't have that environment or pool, so the ID needs checking. A `400` comes back when the environment is archived, so the user needs to choose an active one.